Real-time detection and intervention is what Philip Martin, Uber's Chief Information Security Officer, ranked as defenders' first priority for securing AI systems. In an Anthropic interview published October 13, 2026, he explained it as getting as close as possible to the human entering a prompt in a harness. From there, defenders can tell the person, "You probably don't want to do that," or warn that the tool the model is about to call, or the place it is about to connect to, is probably unwanted.